Fifteen minutes have passed since you selected a bucket for a new workspace, and nothing has been written to it yet. That can happen, because the usual 10-minute window is not a guarantee. Keep watching until the first new object arrives, and wait 10 more minutes from that moment. This timing applies when a new workspace, or one with no bucket, begins using customer-owned storage, the storage in your own cloud account that Enterprise Frontier Safeguards (EFS, in beta) requires.